An administrator named Tomas keeps his company's Anthropic organization configuration in a Git repository. He is writing a Go tool that reads each group of settings, compares it with the repository, and writes back any differences.

One of the groups that his tool can cover is the organization's compliance settings, which the Anthropic Go SDK exposes in beta as `client.Beta.Organization.ComplianceSettings`. `Get` reads the settings through GET /v1/organizations/compliance_settings, and `Update` changes them through POST to that same path.

```go
// query is an anthropic.BetaOrganizationComplianceSettingGetParams
current, err := client.Beta.Organization.ComplianceSettings.Get(ctx, query)

// params is an anthropic.BetaOrganizationComplianceSettingUpdateParams
updated, err := client.Beta.Organization.ComplianceSettings.Update(ctx, params)
```

In the code, `client` is the SDK client and `ctx` is a `context.Context`. Both `current` and `updated` are `*anthropic.BetaComplianceSettings`, so Tomas can write one comparison function that accepts the result of either call.